The maintainer of an open-source web framework shipped a major rewrite in September 2026 and is adding a help bot to the project site. Since Claude Fable 5.2 was released on November 9, 2026, the maintainer expects it to know the rewrite already.

The release date is not the relevant one. Claude Fable 5.2 (`claude-fable-5-2`) has a reliable knowledge cutoff of June 2026, and its training data cutoff is also June 2026. The reliable knowledge cutoff is the date through which a model's knowledge is most extensive and reliable. Claude Haiku 5.5 has the same June 2026 date, while Claude Opus 5.6 and Claude Sonnet 5.6 reach October 2026. The September rewrite postdates Claude Fable 5.2's training data, so the bot should either send the new docs in the model's 1M-token context window or try one of the October models.